`API_URL` and `TUNNEL_ID` are environment variables that `setup init` reads as alternatives to two of its flags. `setup init` is the command that provisions an MCP tunnel on Claude Platform (research preview). `API_URL` corresponds to `--api-url`, the Claude API base URL, which is required. `TUNNEL_ID` corresponds to `--tunnel-id`, the `tnl_...` ID of a tunnel to attach to, which is optional.